Web access is one of the capabilities that comes with Claude Code, Anthropic's terminal-based coding assistant. Claude Code can use it to search documentation, to fetch code examples and for other tasks beyond those two. File operations deal with the files in the user's project and terminal access runs commands, while web access is the capability that reaches material on the web.